A finance manager and a CFO relate to the same problem in different ways, and putting both through one interview framework flattens the difference between them. For a founder whose hypothesis covers more than one persona, meaning more than one type of person with the problem, the suggested remedy is to have Claude design a separate set of interview questions for each. This advice appears in the Idea stage chapter of "The Founder's Playbook: Building an AI-Native Startup," a guide from Anthropic.